**Local Cowork tasks and Claude Code cloud sessions stay behind**

Diego builds mobile apps. He has Cowork tidying a folder of assets on his laptop, and he starts Claude Code sessions from his phone during his commute. With a move from his personal Claude account to his startup's Team organization coming up, he expects both to appear in the new workspace.

Neither will. Cowork tasks that run only on his computer don't move when a personal account migrates to a Team or Enterprise organization. He can recognize them because each shows a banner saying it runs only on the computer. Those tasks and the folders he has connected stay on the computer, and he should copy anything he wants to keep.

Claude Code cloud sessions don't move either. That covers sessions on the web, scheduled tasks, and mobile, so his commute sessions are left behind.